**Putting a customer's question into a Managed Agents request body**

Suppose a customer asks "Where is my order #1234?" and an application forwards it to a Claude Managed Agents session. The sentence becomes the `text` of a text block, the block goes in a `content` array, the object holding that array is the event, and the event is wrapped in an array named `events`. This body is posted to the beta Send Events endpoint, and the event's type is `user.message`:

```json
{"events": [{"content": [{"text": "Where is my order #1234?", "type": "text"}], "type": "user.message"}]}
```